# Recipe: verify a build inside a Claude Code plugin eval

**Goal.** A plugin's skill generates a source file, and you want a `claude plugin eval` case to show that the project still builds afterward. Graders are pass/fail checks applied after a run, so the run has to leave evidence for them to inspect.

**Step 1: have the prompt produce the evidence.** In the body of the case's `prompt.md`, ask Claude to run the build and save the outcome:

```markdown
Add a date-formatting helper to this project. Then run npm run build
and write the outcome to build-result.txt.
```

Each run starts in an empty working directory, so the project has to be set up as part of the case, and the case must allow the tools the task needs.

**Step 2: grade the outcome file.** Point a grader at `build-result.txt` to check that it records a pass.

**Step 3: assert that the command ran.** Add a `tool_used` grader whose `input_match` names the build command, `npm run build`. The same approach works for a test command.

**Step 4: grade the generated source with `regex`.** Long output such as a generated file belongs to a `regex` grader over the file's contents. It examines the entire file the same way on every run, whereas an `llm` grader's verdict varies more as the text grows.

**What you end up with.** The file graders cover the result, and `tool_used` covers the steps; `tool_order` is another option for steps. Having a grader on each side is the recommended shape for a case. `regex` and `tool_used` are computed from the transcript and files, so neither adds to the run's cost.